**Q: Python dev here. Any reason not to just set `tools[-1]["cache_control"]` on my tool list and be done?**

That direct assignment does work for prompt caching in the Claude API, but it modifies your original tool definitions, which can cause issues if you reorder the tools later. The recommended Python pattern copies the list and the last tool first, then adds the cache control field to the copy:

```python
if tools:
    tools_clone = tools.copy()
    last_tool = tools_clone[-1].copy()
    last_tool["cache_control"] = {"type": "ephemeral"}
    tools_clone[-1] = last_tool
    params["tools"] = tools_clone
```

Here `tools` is your list of tool schemas and `params` holds the request parameters. Both copies matter: one for the list and one for the final tool schema. Your originals stay untouched, and whichever tool is last gets the marker.